**Q: I've never touched the Claude Agent SDK and the multi-agent samples look intimidating. Which of Anthropic's demos should a beginner open first?**

Start with Hello World. Within the `anthropics/claude-agent-sdk-demos` repository, it is the simple getting-started example, written to help you understand the basics of the Claude Agent SDK. Once you have cloned the repository, you'll find it in the `hello-world` directory:

```bash
cd hello-world
```

Follow the README in that folder to set it up. Don't confuse it with Hello World V2, a separate demo that covers the V2 Session API (`unstable_v2_*`). Both, like the rest of the repository, are intended for local development only, not for production or use at scale.